Hannah, a privacy program manager at a retailer, tries a command for opening a separate client file and gets a polite explanation instead of a new folder. She wonders whether her installation is broken.

Nothing is broken. The matter-workspace skill in the privacy-legal plugin of Anthropic's claude-for-legal repository first reads the `## Matter workspaces` section of the practice-level CLAUDE.md. When `Enabled` is `✗`, the skill tells Claude not to raise an error, because the disabled state is the expected one for in-house users.

Claude is told instead to explain that matter workspaces, which keep each client's context separate, are off and that the plugin works from practice-level context automatically. Users who actually work across multiple clients should re-run this command and select a private-practice setting:

```
/privacy-legal:cold-start-interview --redo
```

With one client, Hannah does not need `/matter-workspace` at all.